**Q: My understanding is that the Schwab Advisor Services connector only lets Claude read data, and that our staff won't see anything beyond what our firm already allows them. Do I have that right?**

Yes, on both counts. The Schwab Advisor Services connector for Claude provides read-only access to information available through Schwab Advisor Center. Position details, transaction information and alerts are among the kinds of information it covers, and the listing says there is more beyond those. The connector also respects the user data access permissions that the advisor's firm has established, so the firm's permission settings continue to apply when a user asks questions through Claude.